Shortening the time that Claude Opus 4.6 spends producing output tokens was the purpose of a research preview that opened on February 7, 2026. Generation could be up to 2.5x as fast, at premium pricing, and developers had to join a waitlist for access at launch. The Claude API exposes the option through the `speed` parameter, and Anthropic named it fast mode.